# Review of a draft rollout plan for Claude for Teachers

A school IT team drafted a plan for deploying Claude for Teachers across a US K-12 district. Each line of the draft appears below with the reviewer's comment.

**"An interested teacher will apply from a personal email address."** Change both parts. The applicant must be authorized to set up technology for the school or district and must use a school or district email address. The deployment is a free Claude Enterprise organization set up by an authorized administrator, such as a district technology leader or a school IT staff member.

**"Only the applicant's email is needed."** Setup needs three more things: a document showing the applicant's role (an employee ID is one example), access to the domain's DNS records, and access to the identity provider.

**"The organization is ready as soon as the form is submitted."** A verification stage is missing. At claude.ai/k12districts, the applicant confirms authorization and accepts the US K-12 Terms of Service, the US K-12 Public Sector Addendum, and the US K-12 Data Processing Agreement. Anthropic's partner Goodstack then checks the affiliation, and the link to the new organization comes by email on approval.

**"Each teacher will accept the K-12 terms separately."** Remove this line. The organization has one set of K-12 terms and a data processing agreement, accepted a single time for everyone.

**"Admin capabilities: unknown."** Fill in the standard Enterprise controls, which are verified domains, single sign-on (SSO), automatic account creation, roles, usage, and the Compliance API. Add that existing teacher accounts on the district's domain can be brought into the organization.